Helen administers Microsoft systems at an engineering firm and already edits data retention and sharing settings for the firm's Claude organization. She expects the same access to let her link the company's Microsoft tenant and pick which labels Claude should block, but those controls aren't available to her.

The feature is sensitivity labels on the Claude Enterprise plan. Setting it up means connecting a Microsoft Entra tenant and choosing labels to block, and both steps remain Owner-only. Helen's role is set to "Custom," and her custom role has the Privacy admin permission at "Can manage." That level covers retention periods, data exports, sharing settings, geolocation, US-only inference, and encryption, but the Privacy permission doesn't cover sensitivity labels.

An Owner or Primary Owner has to connect the tenant and select the labels, so Helen should hand that setup to one of them.